Eric Ciarla, Firecrawl's cofounder and Chief Growth Officer, described how work moves between people with Claude Tag, Anthropic's agent for team channels. "A teammate can start an investigation in Slack and leave the working context visible for someone else to steer," he said. "The AI session can become part of a team handoff." Anthropic's case study also reports that Firecrawl's support engineers now take their own tool requests to a merged fix in a single thread.